# Worked example: two servers, one skill name

A host application connects to two MCP servers that both implement the Skills extension (`io.modelcontextprotocol/skills`), which exposes Agent Skills over MCP. The host assigns them the labels `team` and `vendor`. Each server offers a skill named `code-review` at `skill://code-review/SKILL.md`.

**Listing.** Both skill entries arrive through `skills/list`. The host must not let one skill silently replace another of the same name, so it keeps both and shows each with its origin.

**Loading.** The user picks the `team` skill. The host holds on to the entry it used for loading, and it keeps that entry at least until this `SKILL.md` leaves model context. The loaded instructions are tagged with their originating server.

**Reading a supporting file.** The instructions mention `references/checklist.md`, which resolves to `skill://code-review/references/checklist.md`. The `vendor` server might serve an identical URI, but the host must bind the skill's resource reads to the originating server through the host-assigned label. The `resources/read` request goes to `team`.

**Crossing servers.** Later the model asks to read a resource on `vendor` while acting on the `team` skill. This is a cross-server read, and it requires explicit approval for that single call, with both servers named. A second such read needs its own approval.

**Restarting.** The host cached the verified checklist on disk. After the application restarts, that file must still be identified with its MCP origin, here `team`. The cached files must also stay out of the paths scanned for filesystem skills, so discovery does not report a third, local `code-review`.